"Do I place the markers myself or let the API handle it?" asks a developer building a podcast-production agent. The agent has fixed instructions and tool definitions, followed by a conversation that grows as it drafts show notes and checks links.

For agent loops on the Claude API, the robust prompt-caching setup uses both methods. Put one explicit breakpoint, a `cache_control` marker, on the static prefix, meaning the part that never changes. Then enable top-level automatic caching to cover the tail, the turns that pile up after it.

The two parts do different jobs. Automatic caching amortizes its cost only within one conversation, which suits the growing tail. The explicit breakpoint lets separate episodes, each a separate conversation, share the static prefix. Relying on automatic caching alone is not always harmless: in some cases it is a pure surcharge, adding cost without savings.